**Q: Experienced with prompt caching, new to this repo. I assume the commerce-agents merchant prompt separates a cached static part from per-request context?**

That assumption holds. In Anthropic's anthropics/commerce-agents, the `prompt.py` module of the `merchant_agent` package splits the prompt between two functions. `build_static_system` produces the static system prompt, which is cached. `build_dynamic_context` produces the context that is built per request, and that context is fenced.

The `merchant_data` fence is held by the pair of modules `fencing.py` and `memory.py`, along with the extraction prompt. Because `prompt.py` is part of `merchant-agent/core`, the split is among the things that the merchant agent's three paths (Messages API, Claude Agent SDK and Managed Agents) agree on.